An IT administrator at a logistics company is asked every Monday which connectors, such as Atlassian or GitHub, staff actually use with Claude. So far she has been polling team leads by email. On a Claude Enterprise plan, the Get Connector Usage endpoint of the Claude API answers this directly, given an API key with the `read:analytics` scope.

```
GET /v1/organizations/analytics/connectors?date=2026-07-14
```

The endpoint accepts an optional `anthropic-version` header. The response contains a `data` array of `AnalyticsConnectorActivity` rows, sorted by connector name. Each row describes one connector and holds its per-product metrics (`chat_metrics`, `claude_code_metrics`, `cowork_metrics`, `office_metrics`), its user count (`distinct_user_count`), two authentication counts (`managed_auth_distinct_user_count`, `individual_auth_distinct_user_count`) and three tool-call counts (`read_call_count`, `write_call_count`, `unclassified_call_count`). Data is typically available with a 1-day lag and may be revised by a few percent over the following days.